**Routine runs and artifact approval in Claude Code 2.1.292**

Routine runs, both scheduled ones and those started with Run now, changed how they publish artifacts in Claude Code 2.1.292 (October 6, 2026). A run was allowed to publish a new artifact that only the user can see without asking for approval. An exception was kept: an artifact that requests connectors or other access still asks before it is published.